**If we've restricted Claude to our pilot channels, can a curious teammate get around it by inviting the app somewhere else?**

No. Once Claude Tag is limited to chosen channels (**Respond in all channels** off on the **Slack** page, overrides reset, and **Enable Claude Tag in this channel** on for the chosen ones), an invite to another channel doesn't activate it. Claude stays silent there. Someone who mentions `@Claude` gets a notice that Claude is disabled in the channel instead of a reply.

The exception concerns the notice only. In a Slack Connect channel, meaning one shared with another company, Claude posts no notice, so the mention gets no response of any kind.